**Thinking with tool use in the Claude API**

Thinking, the stable Claude API feature that lets Claude reason before it answers, works together with tool use. In a tool loop, which is the series of requests that an application makes while Claude calls tools, the application sends thinking blocks back to the API. A thinking block is the part of a response that relates to Claude's reasoning. Each request of the loop has its own `max_tokens`, a hard limit that covers thinking and text together.